Three routes to Claude run through Amazon: Amazon Bedrock, Amazon Bedrock (bedrock-runtime), and Claude Platform on AWS. On each, describing Claude's output with a JSON schema has stable status. The same status holds on the Claude API, on Microsoft Foundry, and on Claude Models on Google Cloud in both its Google managed and Anthropic managed versions. The feature is called structured outputs.